Too many setups, too little room: a developer speeding up a gardening-advice chat on the Claude API considers crossing off whichever model looks priciest on the pricing page. A measured latency search avoids that shortcut. When the quick first pass, the screening run on a subset of the project's scored test tasks, can't hold every configuration of model, effort and thinking, some are put off. The ones postponed are those with the highest measured cost and seconds per task; list price is never the basis. There is also a floor: each model keeps its place at its default settings, so that no model is left out whole. The expensive-looking model may lose several of its variants for now, but its default configuration still runs.